**Four mistaken assumptions about self-hosted Managed Agents**

Each statement below sounds plausible for a self-hosted environment in Claude Managed Agents (beta) and is wrong. The first three concern fields that `GET /v1/environments/{environment_id}/work/stats` returns for the environment's work queue.

**"`pending` is the backlog."** The backlog is `depth` (`Depth` in Go and C#), the count of items that no worker has claimed yet. Fleet scaling and backlog alerts should be built on that field.

**"`pending` shows how many sessions are being processed."** It counts only items in the gap between a worker's claim and its acknowledgment. Because the worker helpers acknowledge first and process afterward, the figure (`Pending` in Go and C#) remains close to zero in normal operation. Its use is to catch a worker that claimed an item and then stalled, so set the alert on a non-zero value that persists.

**"`workers_polling` is the number of workers I deployed."** The field counts workers that have polled during the previous 30 seconds. A worker that hasn't polled in that window isn't included, which is why the field suits a liveness alert. Java and PHP call it `workersPolling`, and Go and C# call it `WorkersPolling`.

**"Self-hosting makes Managed Agents eligible for zero data retention."** Managed Agents is not ZDR-eligible, and the exception is narrower than self-hosting alone: it covers self-hosted Managed Agents under Legacy ZDR. Sessions are stateful resources whose transcripts persist until you delete them.